**Forum thread: "Where is the remaining budget in the response?"**

**Question.** I enabled the task budgets beta (`task-budgets-2026-03-13`) for an agent on `claude-fable-5-1` through the Claude API. I want to log how much of the budget is left after each request, but I can't find the number in `usage`. Am I missing an SDK method?

**Accepted answer.** Nothing is missing. A task budget is a token allowance for one agentic loop, and its countdown is shown to the model alone. The server injects a marker throughout the conversation that states the tokens left in the current loop and updates it as the model generates thinking, tool calls and output and as it processes tool results. None of that comes back to you: responses have no remaining-budget field, `usage` contains no `task_budget` information, and the SDK has no accessor. For your logs, add up token usage over the requests in the loop. If you carry a budget across compaction, you can pass your own figure forward in `remaining`.

**Follow-up.** Could I compute my own number and send it as `remaining` every time, so both sides agree?

**Reply.** Don't do that while resending full history. The countdown follows tokens the model has processed in the current loop, and it does not follow the tokens you resend between requests, so your count might differ from it. Lowering `remaining` on top of resending the history under-reports the budget. The countdown then drops faster than it should, and `claude-fable-5-1` finishes earlier than the budget allows. The `remaining` field is optional, holds a remainder carried over from a prior request, and defaults to `total` when left out. Choose a generous `total` and let the model regulate itself against its own countdown instead of mirroring it in your client.